**Q: MCP is a stateful, two-way protocol, so serverless hosting is off the table for my server. Correct?**

That description fits the earlier design of the Model Context Protocol (MCP), but it is out of date as of the fifth spec release, announced in Anthropic's Claude changelog on July 28, 2026. That release introduced what the changelog calls a stateless core. MCP moved from a bidirectional stateful protocol to a request/response model. The stated result is that MCP servers can deploy on serverless and edge infrastructure, which covers the kind of hosting you are asking about.